**`beta.messages.create()` has no `output_format` in my editor anymore**

Python, `anthropic` 1.x. Autocomplete doesn't offer it. Bad install?

**Answer:** The install is fine. SDK 1.x dropped the `output_format` parameter from three places: `beta.messages.create()`, `beta.messages.count_tokens()` and the per-request params of batches. The beta token counter only ever took the dict form, so it has no `output_format` at all now. In all three places the JSON schema goes under the `"format"` key of `output_config`:

```python
client.beta.messages.create(
    ...,
    output_config={"format": {"type": "json_schema", "schema": Order.model_json_schema()}},
)
```

Here `Order` is a Pydantic model whose schema is exported as a dict. If you would rather hand over the class directly, switch to a helper that takes types, for example `client.beta.messages.parse(..., output_format=Order)`.